Noor volunteers at a youth sports club in Darwin and uses Claude for the club newsletter. A parent asks her what Australia's online safety regulator actually does with complaints, suspecting that it only publishes advice and leaves it there.

Noor can answer that its work includes acting on complaints. The eSafety Commissioner, the Australian Government's independent online safety regulator, investigates complaints. It also helps to stop, remove and limit the impact of online risks. Anthropic names this among the Commissioner's functions in the Claude Help Center article "Report a Concern: Australian DIS Standard compliance", DIS Standard being the Digital Industry Standard. Noor can point the parent to that article, which links to instructions for referring a matter to the eSafety Commissioner.